Qualifying leads, booking meetings and answering customer questions are the tasks that one Claude Marketplace plugin lists for the AI agents and chatbots built with it. According to that listing, the agents and chatbots handle these tasks "on your site and on WhatsApp", meaning the user's website and the WhatsApp channel. The plugin in question is Landbot, whose agents and chatbots are built and published in Landbot from a coding agent.